**`Parts may be missing here` in Claude Desktop previews**

`Parts may be missing here` is an example of a notice, shown above an SSH or WSL HTML preview in the Browser pane of Claude Desktop's Code tab, that doesn't mention scripts. A notice of this kind means scripts written inside the file do run, while a chart whose library comes from the web stays empty. Where the notice includes an **Export** button, selecting it saves the file, and opening the saved copy in a browser lets web content load.